**Our GitHub org has a dozen plugin marketplace repos. Is there some shorthand so I don't have to list each one in Claude Code's policy?**

Yes, Claude Code calls it an owner wildcard. In managed settings, write a `github` marketplace entry whose `repo` value has the form `"<owner>/*"`, and it matches every repository that belongs to that GitHub owner.

Two limits apply. The wildcard is understood in just two keys: `strictKnownMarketplaces`, the allowlist of marketplace sources that users may add and install plugins from, and `blockedMarketplaces`, the blocklist. It doesn't work in any other setting. It also needs Claude Code v2.1.223 or later, so check the version on your users' machines before relying on it.